`headers`, `username` with `password`, `key`, and `private_key` are the secret fields of the four credential types that the Claude Tag API (beta, Claude Enterprise organizations only) can update. Whichever one you send inside `auth` on a Bundle credential update overwrites the stored value, which is how rotation works. A `bearer` credential takes `headers` listing every header along with its value. A `basic` credential takes both `username` and `password`. For `gcp_service_account_key` the secret is `key`, and for `oauth2_jwt_bearer` it is `private_key`.